The Apollo plugin is a listing in the Claude plugin marketplace that connects Claude to Apollo.io. Its listing describes it as a one-click MCP (Model Context Protocol) server integration, and it names two products where the plugin works: Claude Code and Cowork. With the plugin added, a user can do four kinds of sales work through Apollo.io: prospect, enrich leads, load outreach sequences and query sales analytics.